**Can Claude help me rehearse for a debate, or will it just give me a list of talking points?**

Claude can do more than list points. It can build a debate practice simulator as an artifact, an interactive tool that Claude creates in your conversation. Claude takes your position, researches the strongest opposing viewpoints in depth, and turns that research into a practice environment. Inside the simulator, you defend your arguments against a challenging opponent and get immediate feedback on your responses. If what you need is to test your reasoning under pushback before the real event, ask Claude for this kind of interactive simulator.